# Worked example: reading one Activity Feed event line by line

The Activity Feed is the stream of per-event records that the Compliance API exposes to both Claude Enterprise and Claude Console customers. Security, legal, and compliance teams read it to audit what happened in an organization and to pass events into their own tooling. Asking for a single event is the quickest way to learn its shape, and any key that has the `read:compliance_activities` scope is allowed to do so:

```bash
curl --fail-with-body -sS \
  "https://api.anthropic.com/v1/compliance/activities?limit=1" \
  -H "x-api-key: $ANTHROPIC_COMPLIANCE_ACCESS_KEY" \
  -H "anthropic-version: 2026-10-21"
```

With `limit=1`, the reply holds only the newest event:

```json
{
  "data": [
    {
      "id": "activity_01DeFgHjKmNpQrStUvWxYzAb",
      "created_at": "2026-04-10T08:09:10Z",
      "organization_id": "org_01Wv6QeBcDfGhJkLmNpQrSt8",
      "organization_uuid": "abcdef01-2345-6789-abcd-ef0123456789",
      "actor": {
        "type": "user_actor",
        "email_address": "user@example.com",
        "user_id": "user_01TuVwXyZaBcDeFgH2JkLmN4",
        "ip_address": "192.0.2.34",
        "user_agent": "Mozilla/5.0..."
      },
      "type": "claude_chat_created",
      "claude_chat_id": "claude_chat_01CdEfGhJkMnPqRsTuVwXyZa",
      "claude_project_id": "claude_proj_01KGp4eZNug9ri4kE35RSppq"
    }
  ],
  "has_more": true,
  "first_id": "activity_01DeFgHjKmNpQrStUvWxYzAb",
  "last_id": "activity_01DeFgHjKmNpQrStUvWxYzAb"
}
```

Start from the outside. Four keys sit at the top level: `data`, which is an array of `Activity` records, plus `has_more`, `first_id`, and `last_id`. In this reply `first_id` and `last_id` both match the `id` of the lone record.

Inside the record, the top-level `type` names the event, here `claude_chat_created`, and `created_at` gives its timestamp. The organization appears twice, as `organization_id` and as `organization_uuid`. The `actor` object has its own `type`, `user_actor`, and describes the user through `email_address`, `user_id`, `ip_address`, and `user_agent`. Take care not to confuse `actor.type` with the record's `type`. This particular event also carries `claude_chat_id` and `claude_project_id`, which point to the chat that was created and its project.